Organization discovery in Claude handles the case where one email domain is shared by several organizations. If those organizations are all discoverable, meaning their admins have made them findable at sign-up, a user who signs up with an address on that domain sees every one of them and picks which to join. Membership isn't exclusive either: one person can belong to multiple Team or Enterprise organizations at the same time.